Toggling a setting, keeping the result, and backing out were assigned to separate keys in Claude Code on March 10, 2026. Space switched a setting, Enter saved and closed, and Escape discarded the changes. This arrangement came with version 2.1.72 and applied to the menu opened by the `/config` command.